A script or plain text file attached on claude.ai can end up stored before the organization's AI security server has responded, and rejecting an uploaded duplicate of it might leave the text untouched. The cause is that the app can read such a file and include its text in the message, where the Inference hooks file check (in beta for Claude Enterprise) doesn't apply. This way of handling text and code files is the usual one in the unified Claude experience.